Which code execution tool version should a team look at when it leaves Claude Opus 4.1 for Claude Opus 5.6? If its requests currently list `code_execution_20250522` among their tools, a newer version exists, and the migration is the point at which to weigh adopting it. The upgrade is worded as something to consider. The version to evaluate is `code_execution_20260521`.